NRI assessed whether Claude was suited to enterprise use from the earliest stages, according to the description of NRI's session at Code w/ Claude 2026. The same description states that NRI became one of Japan's first certified Amazon Bedrock resellers. Both points appear as background to the evaluation-first approach that the session presents.